An engineer at a travel-booking startup wants an agent to sign in to outside services for each traveler. Before writing code, he needs to know where this capability runs, how mature it is, and whether session transcripts stick around.

The feature is vaults, which store per-user credentials that a session references by ID. Vaults are part of Claude Managed Agents, currently in beta under the beta header `managed-agents-2026-04-01`. The beta is offered on three platforms: the Claude API, Claude Platform on AWS, and Claude Models on Google Cloud (Anthropic managed).

On retention, Managed Agents is not eligible for ZDR (zero data retention). The one exception is self-hosted Managed Agents under Legacy ZDR. Sessions are stateful resources, so a traveler's transcript persists until he deletes it.